**Honestly, I never remember slash commands. With the Pinecone plugin in Claude Code, am I stuck memorizing them to get anything done?**

No. Slash commands such as `/pinecone:query` are one way to use the Pinecone plugin, but you can also ask Claude directly in natural language. The plugin's marketplace listing gives two sample requests: "list my Pinecone indexes" and "create a new index for my embeddings model." The first looks at what already exists in your Pinecone vector database and the second makes something new, so plain-language requests cover both viewing and creating indexes. You can type such a request into Claude Code as an ordinary sentence.